**Q: My understanding is that the click code in the claude-quickstarts browser-use-demo was written while consulting Playwright's source. Correct?**

Yes. The click emulation methods live in `browser_use_demo/tools/browser.py`, part of the browser-use-demo in the anthropics/claude-quickstarts repository. According to the demo's changelog entry dated 9/23/25, those methods were developed with reference to Playwright's source code during debugging, and the aim was to ensure reliable mouse interactions. The entry lists the original source as Microsoft Playwright's click emulation implementation. That places `browser.py` in the changelog, which exists to record modifications to files derived from or inspired by Playwright code.